A client that wants to limit how much event history an MCP server replays can limit it by time and cannot limit it by count. Asking for "the newest N" events is unsupported for two reasons: many upstream systems have no cheap way to seek backward, and the end from which N is counted is unclear. Starting from a time is universal across replayable systems, as Kafka `offsetsForTimes`, Kinesis `AT_TIMESTAMP` and JetStream `by_start_time` show. The Model Context Protocol Events extension (SEP-3415, created 2026-10-05) expresses this time floor as `maxAgeMs`.